**Does regional routing remove the version header in Rust?**

Moving a Rust program from a `global.` model ID to a `us.` one leaves the client setup untouched. Claude models numbered 4.6 or lower, Claude Opus 4.6 among them, lack support on Bedrock (`bedrock-runtime`) for `2026-10-21`, the API version that the latest Anthropic SDK sends by default, and a request carrying it can fail with a 400. Under either prefix, the client needs the earlier version:

```rust
use anthropic::platforms::bedrock;

let client = bedrock::ClientBuilder::from_env()
    .region("us-west-2")
    // Required for models numbered 4.6 or lower
    .default_header("anthropic-version", "bedrock-2023-05-31")
    .build()?;
```

The `default_header` call for `anthropic-version` supplies it.